A customer-facing mobile app that opens Zoom Contact Center chat or video, and recovers from interruptions, starts by initializing the native SDK's context when the app starts up. For the chosen channel it builds a `ZoomCCItem`. It then initializes the service, attaches delegates or listeners, and launches the UI. These opening steps belong to the native mobile SDK scenario in the contact-center skill of the Zoom plugin, under `partner-built/zoom-plugin` in Anthropic's knowledge-work-plugins repository.